Marisol runs a food bank and brings the same thing to every board meeting: a printed spreadsheet with forty rows of quarterly numbers. The trustees squint at it for two minutes and then move on without asking about the programs that grew.

The Claude app fits this problem because it pairs two abilities: analyzing patterns in program data and creating professional files. Marisol can upload her spreadsheet and ask for presentation-ready charts, infographics, dashboards, trend analyses or impact visualizations that show satisfaction and performance at a glance. Claude Academy's "Visualize program data" use case presents this as an alternative to showing stakeholders numbers in static spreadsheets. She uploads the data as an XLSX or CSV file, makes sure code execution and file creation is enabled in settings, and describes the visuals that her board needs.